**Three kinds of tool in the Claude API, sorted by the work they leave to you**

Tools on Claude Platform differ mainly in where their code runs, and that decides what an application must build.

*User-defined client tools* leave the most to the developer. They suit custom business logic, internal APIs and proprietary data. The application runs each operation and also drives the agentic loop, the repeated exchange in which Claude emits a `tool_use` block and the application answers with a `tool_result` block.

*Anthropic-schema client tools* cover standard development operations: bash, file editing, and desktop and browser control. Execution is still the application's job, but Anthropic publishes the schema. Because that schema is trained-in, Claude calls these tools reliably.

*Server-executed tools* cover web search, web fetch and a code sandbox. Anthropic executes them, so the application consumes results and does not produce them. These tools have a loop of their own in Anthropic's infrastructure. Behind one request, Claude may run several searches or code executions, judging after each whether it has enough, with no involvement from the application.

The categories meet when Claude makes parallel calls that mix them. Suppose one group of calls contains `web_search` and the client tool `text_editor`. Control returns to the application before the search runs. The response carries `stop_reason: "tool_use"`, and the `server_tool_use` block for the search has no result block so far. The application runs the editor command and returns its `tool_result`, and the API then performs the search. A missing result in this situation is the expected behavior.